"I picked RS256 in WorkOS, so why do the tokens still say ES256?" writes the developer of a car-wash subscription app that offers Claude account login. The two settings do different jobs. In Sign in with Claude (beta), an algorithm option in a library or service, whether `openid-client`, NextAuth.js, Spring Security or WorkOS, changes only which ID tokens that software accepts. Anthropic keeps signing as before. The single control over how Anthropic signs is **ID token signing algorithm** on the app's **Settings** tab in the Claude Console, which someone with the Admin role can change. Since WorkOS has an ES256 option, the first fix that fits here is to set the WorkOS **ID token signing algorithm** back to ES256 in the OIDC connection's **Advanced settings** and leave the app as it is.